**`stop_reason` values for an unfinished advisor call**

`stop_reason` in a Claude Messages API response shows how to continue when a call to the beta advisor tool (`advisor_20260301`) is still pending.

| Client `tool_use` awaiting your result in that turn? | `stop_reason` | When the advisor model runs |
| --- | --- | --- |
| No | `"pause_turn"` | On resumption |
| Yes | `"tool_use"` | At the start of your next request, after you send the `tool_result` blocks |

In the first case, the response contains a `server_tool_use` block that has no result.